**We use an access token, not an API key. Can I still find out which Claude workspace absorbs our usage?** *The token headers seem to show a workspace cap and I don't know whose.*

Yes. Read the `anthropic-workspace-id` response header, which contains the ID of the workspace that your credential resolved to, whether that credential is an API key or an access token. That workspace is the one the Claude API request counted against.

It pairs well with the `anthropic-ratelimit-tokens-*` headers. Those show the most restrictive limit in effect, which can be a workspace's per-minute token limit once it has been exceeded. Logging the workspace ID with those values lets you match the numbers to a specific workspace.